**Storing session transcripts in an object store**

On an object store, a Claude Agent SDK session transcript can be kept as a series of part files, with a new part for each `append()` call. Reading takes three steps inside `load()`: list the parts, sort them, then concatenate them into a single transcript. This storage model is the one used by the SDK's object-store reference `SessionStore` adapter, whose example backend is S3. Python developers copy it from `s3_session_store.py`, and TypeScript developers from `examples/session-stores/s3`, since it is not distributed as a package.